**Not knowing what to ask first**

A newly hired account manager, Tomás, has heard that Claude can help in his company's Slack. His draft message reads "how can you help me?", and he suspects the reply would be hard to evaluate.

With Claude Tag in Slack, opening prompts work best when the scope or the output has a limit. One option is a discovery task:

```text
@Claude learn what you can about my role from this workspace, then tell me three tasks you could take off my plate this week.
```

Three items can be judged in ten seconds and reused as a menu of next tasks. A lower-stakes option suits a channel Tomás has been following:

```text
@Claude catch me up on this channel since Monday.
```

"Since Monday" bounds the work, and Tomás can grade the summary himself because he was there.